**Pointing Anthropic's email demo at Gmail's IMAP server**

Host `imap.gmail.com` and port `993` are the IMAP settings for Gmail in the Email Agent Demo, Anthropic's local-only Claude Code SDK sample. They are set through `IMAP_HOST` and `IMAP_PORT`. The Gmail address goes in `EMAIL_USER`, a 16-character App Password rather than the normal account password goes in `EMAIL_PASSWORD`, and the Anthropic key goes in `ANTHROPIC_API_KEY`. All five are stored as plain text in the file `.env`:

```env
IMAP_HOST=imap.gmail.com
IMAP_PORT=993
EMAIL_USER=your-email@gmail.com
EMAIL_PASSWORD=your-16-char-app-password
ANTHROPIC_API_KEY=your-anthropic-api-key
```